**Rendering limits of the Zoom Cobrowse SDK**

The Zoom Cobrowse SDK has four known rendering limits. High-resolution images may be compressed. Different screen sizes may cause CSS media query differences. Cross-origin images may not render, and cross-origin fonts may not render either, in both cases because of CORS restrictions. The `zoom-cobrowse-sdk` skill in the partner-built Zoom plugin (anthropics/knowledge-work-plugins) describes each of these as something that may happen during co-browsing.